Priya maintains a Windows desktop tool that sits in on her company's sales calls without signing in as anyone. Her manager asks when that approach stops working, so she can plan the rewrite.

The Windows Meeting SDK troubleshooting guide in the partner-built Zoom plugin (in the anthropics/knowledge-work-plugins repository, written for Zoom Windows Meeting SDK v6.7.2.26830) gives two 2026 enforcement dates. The first is February 7, 2026: from that day OBF tokens must be valid, which the guide defines as well-formed and not expired. The second is March 2, 2026: from then on anonymous joins are no longer allowed, and an app must provide a valid OBF or ZAK token.

Priya's tool joins anonymously, so March 2, 2026 is the date that affects it. If she switches to OBF tokens, the February 7 validity rule applies to them as well.